One stubborn transcript halts an elevator manufacturer's whole monthly export. The job was reading that desktop session from its first message forward, collected some pages, hit a "too large" refusal, then threw everything away and exited.

In Claude's Compliance API, an oldest-first request to `GET /v1/compliance/apps/sessions/local/{session_id}/messages` can still return a 400 with the code `transcript_page_read_limit_exceeded` in `error.details.error_code`. It concerns one local session, that is, one session run on a user's machine, and a retry is not the answer.

The job should handle it in four steps. It retains the pages fetched so far, records that session as incomplete, moves on to the remaining sessions, and logs the `request-id` response header of the failed call. Someone then contacts the company's Anthropic representative and supplies that `request-id` value.